A pause before the first streamed event can come from an early refusal. If the requested model declines with nothing written yet, the Claude API's server-side fallback beta makes the first event wait for the fallback attempt to begin. The order is then fixed: the `fallback` block marking the switch precedes the answer. Because the stream opens only once the second model's attempt is under way, the model named in `message_start` is the fallback model and not the one you requested.